After listing Slack's server address on the agent, a developer for a catering company's order desk reaches the tool list and starts pasting the same address there. The Go SDK expects something shorter.

With Claude Managed Agents (`client.Beta`), each entry of an agent's `Tools` is an `anthropic.BetaAgentNewParamsToolUnion`. The variant that adds the tools of an MCP server (an external tool provider) is `OfMCPToolset`. It takes a pointer to `anthropic.BetaManagedAgentsMCPToolsetParams`, which identifies the server by name in `MCPServerName`. The URL stays in the `MCPServers` declaration:

```go
MCPServers: []anthropic.BetaManagedAgentsURLMCPServerParams{{
    Name: "slack",
    URL:  "https://mcp.slack.com/mcp",
}},
Tools: []anthropic.BetaAgentNewParamsToolUnion{{
    OfMCPToolset: &anthropic.BetaManagedAgentsMCPToolsetParams{
        MCPServerName: "slack",
    },
}},
```

Note the `&`, since the variant holds a pointer. Both fields go into `anthropic.BetaAgentNewParams` for `client.Beta.Agents.New`, and the Slack credentials come from a vault attached to the session.